**I'm new to project tags in Claude's Admin API. How do I see which tag keys exist, see their values, and add a value to a list?**

Four endpoints handle tag keys and their value lists in the project tags beta (beta header `ce-project-tags-2026-10-09`). All paths go under `https://api.anthropic.com/v1/organizations/apps`:

| Endpoint | Request |
| --- | --- |
| List Project Tag Keys | `GET /project_tag_keys` |
| Get Project Tag Key | `GET /project_tag_keys/{project_tag_key_id}` |
| List Project Tag Values | `GET /project_tag_keys/{project_tag_key_id}/values` |
| Add Project Tag Value | `POST /project_tag_keys/{project_tag_key_id}/values` |

The first two read tag keys, either the list or one by ID. The last two share a path: `GET` reads a tag key's values, and `POST` adds one value to its list.